**Claude apps gateway: `GET /protocol`**

The Claude apps gateway is Anthropic's self-hosted gateway. It serves a reference for its own endpoints at this route:

```
GET /protocol
```

The reference covers five groups of endpoints on that gateway: sign-in, inference, managed settings, model discovery, and telemetry. Its scope is the Claude apps gateway itself, as distinct from the general compatibility requirements that any LLM gateway product must meet to work with Claude Code.